**Team proposal: replace ad hoc prompt edits with a measured loop**

*Current state.* Last month we finished building an eval for our Claude-powered translation-review app. We can now score any version of it, but we still edit by instinct and check the score occasionally.

*Proposal.* Move to the stage that follows eval-building. Building gave us an instrument; hill-climbing uses that instrument to shift a chosen number. The workflow is entered through the `/claude-api hillclimb` command.

*What moves and what stays.* Our edits go into the app's codebase. The eval is left fixed, so that scores from different rounds are measured the same way.

*Procedure for each round.*
1. Run the eval.
2. Read the failures.
3. Change something in the codebase.
4. Run the eval again.

We repeat this until the score levels off or we have used up the budget.

*Risk.* Nothing in those four steps is difficult, and following them does not guarantee a useful result. The outcome depends on how carefully we work. Two habits address our known weaknesses:

- **Attribution.** After any round, we must be able to state which change caused which effect. Today we often cannot.
- **Record-keeping.** Everything attempted gets written down cleanly, including changes we abandon, so that anyone on the team can see what has already been tried.

*Requested decision.* Approve time for one climb on the translation-review app and name the person who will answer the workflow's questions.